A junior engineer, Lin, is writing Terraform that lists only one folder of a memory store. She asks a colleague whether she can filter on any string at all, or whether some values are a bad idea.

Some are. In the Anthropic Terraform provider (public beta), the `anthropic_beta_memories` data source filters with `path_prefix`, which returns only memories whose path starts with the given value. That value appears in request URLs. For this reason it should not include secrets or personally identifiable information.

A descriptive folder name is the kind of value that fits:

```hcl
data "anthropic_beta_memories" "notes" {
  memory_store_id = "memstore_..."
  path_prefix     = "/notes/"
}
```

Lin also has to end the prefix with `/`, as `/notes/` does. If she leaves the argument out, the data source lists the whole store.